**`Ctrl+S` in agent view**

`Ctrl+S` changes how Claude Code's agent view groups background sessions: by directory instead of by state. State grouping, with headers such as `Needs input`, `Working` and `Completed`, is the default. Your choice persists across runs, so it's still in effect the next time you open agent view with `claude agents`. Agent view is in research preview, and its keyboard shortcuts may change.